An investigation into a deploy incident can end once the timeline accounts for the symptom, and until then the checks run in sequence. The timeline comes first. The health of the deploy pipeline comes second, and the receiver's view of incoming calls third. Next is the question of whether deployment automation undid a human's manual fix, and the final step is reading one representative failure in its full log. This ordered set of five first checks, with its stopping rule, comes from the deploy-rollout triage reference, a fictional worked example in Anthropic's On-Call Kit.